The M&A seed documents in the cold-start interview of Anthropic's claude-for-legal corporate-legal plugin are two files that Claude asks the user to provide. One is the standard diligence request list, the one used on the buy side or expected on the sell side. The other is an issues memo from one prior deal, which must be a closed deal, nothing live. Both feed `/diligence-issue-extraction`, which reuses the user's section structure, severity scheme and finding template on every future deal in place of a generic template.